Dmitri likes to open his work as a draft on GitHub and leave it that way for days. His teammates get automatic fixes on their pull requests, but his failing checks stay red. An outside contributor's pull request from a fork gets no help either.

Both cases match how PR Steward, a Claude agent in public beta on Team and Enterprise plans, chooses its work. It skips drafts, pull requests from forks, and pull requests opened by someone without write access to the repository.

Dmitri has two ways forward. In a repository set to **On**, marking his draft as ready for review starts PR Steward. Alternatively, an Owner or Claude Ship admin can change the repository's setting so that PR Steward includes drafts. The setting can also go the other way, so that PR Steward normally starts only when someone asks it to.